**Before I spend a day diffing payloads: my Claude API loop writes almost the full conversation to cache on each request. Anything quicker to check first?**

Yes. When `cache_creation_input_tokens` sits near the full conversation size every time, either the prefix is being rewritten upstream of the cache breakpoint, or the cause is one that payload diffs and cache diagnostics (the server-side comparison, where the platform has it) cannot localize. Rule out the two invisible causes first:

1. **The model.** With thinking enabled on a model that strips prior-turn thinking blocks, invalidation happens server-side.
2. **The turn shape.** One turn appending more than 20 positions pushes the previous entry out of the 20-block lookback window. Parallel tool-call runs collapse to one position.

If neither applies, diff the payloads or use cache diagnostics to find the rewrite.